**Lost work after a dropped connection**

What should a client report when it began a call's work, disconnected, and can no longer find out how the work ended? With async tools in Claude Managed Agents (beta, header `managed-agents-2026-04-01`), it returns an error result stating that the outcome is unknown, and it doesn't rerun the call. When the work survived, the client sends the result once it is available. Telling started calls apart from new ones depends on a record of started calls, which the client maintains itself.